A service that starts a Claude Managed Agents session for each incoming request should not also make a new agent every time. Agents persist after creation, carry versions and can be reused, so one stored ID serves all subsequent sessions. The pattern in the TypeScript SDK has two stages: a setup step creates the agent and saves its ID, and request handlers pass the saved ID to `client.beta.sessions.create`. The call confined to that setup step is `client.beta.agents.create`.